**Q: My clicks land in the wrong place once I downscale screenshots. Which coordinate system is the model using, and does it change after a zoom?**

It stays the same. With the beta computer toolset in the Anthropic TypeScript SDK, every coordinate the model sends is in pixels of the full screenshot. It is never in pixels of the display or of a `zoom` image. Your `BetaAbstractComputerToolset20260801` subclass therefore has three duties: scale incoming coordinates to display pixels, report `cursor_position` back in screenshot pixels, and keep the capture size fixed for the whole session.

Watch how you scale, too. Write the converted values into a new array and leave `input.coordinate` untouched, because the arrays in a tool's `input` are shared with the message history.